A weather-station dashboard needs Claude's forecast summaries in a machine-readable shape. An old blog trick tempts its C# developer: start the model's answer with an opening brace so that it has to continue as JSON. The project targets `claude-opus-5-6`.

That trick is assistant prefill, a trailing `AssistantMessageParam` in the input, and it returns a 400 on this model. Prefill is unsupported on Fable 5/5.1/5.2, Mythos 5/5.1/5.2, Opus 4.6+, Sonnet 4.6+ and Claude Haiku 5.5.

Structured outputs take its place on these models. In the Anthropic C# SDK they are set through `OutputConfig.Format`, the `Format` property of the `OutputConfig` object on `MessageCreateParams`. The dashboard's request should state the required shape there and leave out the seeded brace, so that `Messages` holds no trailing assistant turn.